**Stable entries and shifting entries in an Anthropic allowlist**

When judging which allowlist entries for Anthropic traffic will stay accurate, two groups of addresses are liable to shift. The unlisted sources of some calls on Claude Platform on AWS and certain other clouds and regions can change, and so can the addresses of Claude's hosted browser, found at claude.com/.well-known/sail under `Claude-Agent`. The entries that change only with notice are Anthropic's fixed IP addresses, its listed outbound and inbound ranges.